On a weekend prototype of a tabletop-game narrator, a hobbyist wants to look at the trace data from his Claude calls. He has no monitoring backend and would be happy just reading it in his terminal.

OpenTelemetry tracing with the Anthropic TypeScript SDK can print straight to the console. Three classes from `@opentelemetry/sdk-trace` are involved. `TracerProvider` is the object that gets registered as the source of spans, the records of individual operations. It takes a `spanProcessors` list, which here holds one `SimpleSpanProcessor`. That processor receives its exporter as `{ exporter: ... }`, and `ConsoleSpanExporter` is the one that prints each span.

```typescript
import { trace } from "@opentelemetry/api";
import {
  ConsoleSpanExporter,
  SimpleSpanProcessor,
  TracerProvider,
} from "@opentelemetry/sdk-trace";

const provider = new TracerProvider({
  spanProcessors: [new SimpleSpanProcessor({ exporter: new ConsoleSpanExporter() })],
});
trace.setGlobalTracerProvider(provider);
```

He places this code ahead of the narrator's first Claude call, since the provider must be registered before any call that should be traced.